A finance director's company bought a competitor. It paid deal fees, spent money combining the two businesses and is still investing in joining them up. She needs to know which of these amounts can be removed when presenting adjusted earnings. The datapack-builder skill in the investment-banking plugin of Anthropic's financial-services GitHub repository draws a line within acquisition-related costs.

Transaction fees and integration costs are added back to EBITDA (earnings before interest, taxes, depreciation and amortization). Ongoing integration investments are not added back. The skill requires specific amounts to be documented by type, so fees and integration costs are recorded separately, and it requires a source citation for each adjustment. Citations take the form of document page numbers, URLs or data source references.